**Q: When an employee publishes a skill to our Claude organization, an owner always has to approve it first, right?**

Only if Publishing is set to "Requires review." With that setting, an owner checks each skill and plugin before it reaches everyone. When Publishing is set to "Open," whatever a user publishes goes straight into the organization library without review and becomes available to your whole organization.

Organization-wide skill management is available on Claude Team and Enterprise plans, and any user can publish to the organization when Publishing is on. Pick "Requires review" if you want an owner's check in that path. Sharing a skill peer-to-peer or with a group works differently from publishing: neither kind of sharing requires owner approval.